A used-car comparison site routes each question to a model by difficulty, and many questions include a link to a dealer's listing. The developer needs to know which Opus, Sonnet and Haiku models the router may pick when Claude has to read that page.

The web fetch tool on Claude Platform, which retrieves webpages and PDFs, supports these:

- Opus: `claude-opus-5-6`, `claude-opus-5-5`, `claude-opus-5`, `claude-opus-4-8`, `claude-opus-4-7`, `claude-opus-4-6`, `claude-opus-4-5-20251101`
- Sonnet: `claude-sonnet-5-6`, `claude-sonnet-5-5`, `claude-sonnet-5`, `claude-sonnet-4-6`
- Haiku: `claude-haiku-5-5`, `claude-haiku-4-5-20251001`

The router should treat dynamic filtering, where Claude trims fetched content with code, as a separate condition. It is available with Claude 4.6 and later models and Claude Mythos Preview, which leaves out the two 4.5 models listed above.